Sessions created by one Claude Code Remote Control server (the process that phones and browsers connect to) can make conflicting edits when they all work on a single copy of your files. That sharing is the `same-dir` mode, which applies if you haven't saved another default. Giving every on-demand session a separate git worktree is the job of `worktree` mode, provided you have a git repository or a `WorktreeCreate` hook. To serve just one session and refuse further connections, choose `session`, which can be set only at startup. All three are values of the `--spawn` flag:

```bash
claude remote-control --spawn session
```